**Unlisted repository access on a Claude Tag Bundle**

Unlisted access is repository access that a Bundle holds but a read of its lists leaves out, such as access to a personal account's repositories or to a disconnected GitHub organization. In the Claude Tag API (beta, Claude Enterprise only), it stays in the Bundle even when you clear both the write access and read-only lists, so change it in claude.ai. There is one exception: adding `owner/*` drops access to the repositories that the GitHub App stopped reaching in that GitHub organization.